When a claude.ai usage limit interrupts a task in Claude Code, the session can stay open, wait for the reset, and then carry on with the work without your input. That is the default behavior, and the setting behind it is `autoContinueAtUsageLimit`, a Boolean whose default is `true`. The key needs Claude Code v2.1.234 or later. If you would rather decide each time, set it to `false`: no wait begins automatically, and you can still choose to start one from the usage-limit options menu.